To flag a widget that Claude built for the iOS Home Screen, start from either of two places. One is the Home Screen, where the tap has to land on the widget outside its buttons. The other is Artifacts, where the widget can be opened. From there, tap "···" and choose "Report content." These steps apply to Claude-made widgets on iPhone and iPad, which Pro, Max, and Ultra plans have in beta.